A tool result that enters a 4-request session on the second or third request is read again only once or twice. That pattern described most input tokens in Anthropic's internal set of 79 Claude Managed Agents tasks, where 4 requests was the median session length. Re-priced as uncached, the Claude Haiku 5.5 run came to only 1.7 times its cached token cost, counting each session separately, and a second run gave the same figure. Short sessions limit how much prompt caching can save.